Tomasz, who handles cost tracking for an engineering department, wants each request from the company's Claude apps gateway tagged with a numeric cost-center code and a yes-or-no flag that the internal proxy logs. His first draft typed the bare number and the bare word `true`.

The upstream `headers:` map in `gateway.yaml` is the right place for fixed tags like these, but its values are text. A number, `true`, or `false` has to be quoted so that YAML reads it as text:

```yaml
    headers:
      x-cost-center: "4410"
      x-internal: "true"
```

Each value must also be printable ASCII with no space at the start or end, so an accented team name or a pasted trailing space is not allowed. The feature needs Claude Code v2.1.277 or later on every gateway replica, and the provider sees these headers too unless the proxy removes them.